To see what competitors did, Anthropic's Small Business plugin has Claude look through public material: rival websites and pricing pages, social and ad activity, job postings, and press coverage. The list of rivals comes from a saved watchlist, which starts with three or four names the owner gives the first time. No connector is needed, though a HubSpot connection contributes win-loss notes. This web research is Step 3 of the `marketing-monday` skill and runs inline within it.